Anthropic's scientific-problem-selection skill, which ships in the bio-research plugin for life science researchers, sets out three outcomes it expects at the 6-month mark. The first is faster decisions, which the skill attributes to the scientist having a framework. The second is productive handling of adversity. The third is an absence of existential crises, with the reason given as risks having been mitigated.